Kwame maintains a homework helper on Amazon Bedrock that receives everything from one-line definitions to long physics problems. He has been sketching a classifier that guesses each question's difficulty and assigns a reasoning allowance before calling Claude.

On current Claude models, such as Claude Opus 5 and Claude Sonnet 5, he does not need it. Thinking, the reasoning Claude does before its final response, runs on these models as adaptive thinking and is on by default. Claude decides how much reasoning each request needs, and there is no token budget to manage. Simple questions often come back quickly, while harder ones get more reasoning time.

If Kwame wants to guide the amount, he can combine adaptive thinking with the effort parameter, which acts as soft guidance. The Claude 4.5 models (Haiku 4.5, Sonnet 4.5 and Opus 4.5) and earlier models do not support adaptive thinking and use a manual budget.